**One hotkey for a mixed Mac and Windows newsroom**

Farida trains reporters at a newspaper whose desks mix Macs and Windows PCs. Her handout needs two sets of instructions for calling up Claude from the keyboard, and new hires keep following the wrong set.

The newspaper runs Claude Desktop as a third-party (3P) deployment, so its administrator can set the managed-configuration key `quickEntryDefaultShortcut`, shown in the app as "Default Quick Entry shortcut". This string key, available since version 3.1623.0, sets the shortcut that opens Quick Entry:

```json
{ "quickEntryDefaultShortcut": "Ctrl+Alt+K" }
```

The two handouts exist because an unset key keeps the built-in shortcut, which is a double-tap of Option on macOS and `Ctrl+Alt+Space` elsewhere. The configured value is only a default. It applies to users who haven't set their own shortcut in Settings, so a reporter who already chose one keeps it.